**Q: Quick sanity check before I request scopes: managing Digital Signage for sub accounts' Zoom Rooms comes under `room:master`, correct?**

Correct. The classic OAuth scope `room:master`, described as "View and manage sub account's Zoom Rooms information", lists Digital Signage management APIs among its associated calls. Content folders and library playlists each have add, update and delete APIs. Content items have Update a Digital Signage content item attributes and Delete a Digital Signage content item. Two more are Add a digital signage URL and Update E911 digital signage. The listing appears in the Room category of the classic scopes reference in the Zoom plugin's `oauth` skill, part of anthropics/knowledge-work-plugins.